Reactive loops are what Anthropic's "Multi-agent coordination patterns" calls the harder failure mode of shared state, the pattern where agents coordinate through a common store. Agent A writes a finding, Agent B writes a follow-up, Agent A responds, and tokens keep burning on work that isn't converging. Anthropic treats this as a behavioral problem needing first-class termination conditions: a time budget, a convergence threshold (no new findings for N cycles), or a designated agent that decides when the store contains a sufficient answer. Systems that treat termination as an afterthought tend to cycle indefinitely or stop arbitrarily when one agent's context fills.